**Storage hygiene for the Claude API memory tool**

Storage hygiene refers to the client-side care of files that an agent writes through the Claude API memory tool (`memory_20250818`), which provides persistent notes in a `/memories` directory. It covers three practices. Track file sizes so that storage does not grow without bound. Consider clearing out memory files that have not been accessed for an extended time. Validate paths against path traversal, meaning paths crafted to reach locations outside the memory directory. All three are carried out in the developer's own client-side code.